**How do I clean older model versions out of Claude Code's `/model` menu for my whole org?**

On Amazon Bedrock and Google Cloud's Agent Platform, the picker can show versions older than the ones you pinned. To hide them, add the `modelPicker` key to your managed settings, set `replaceBuiltInOptions` to `true`, and list the rows you want in `options`. This example suits a deployment that pins Fable, Opus, Sonnet, and Haiku:

```json
{
  "modelPicker": {
    "replaceBuiltInOptions": true,
    "options": [
      { "model": "fable" },
      { "model": "opus" },
      { "model": "sonnet" },
      { "model": "haiku" }
    ]
  }
}
```

Hiding a row doesn't block the model. A user can still select a hidden model by its ID, for example with the `--model` flag. If you need a model to be off limits, restrict model selection instead.